**`client.Beta.Files` and `client.Beta.Skills` in Anthropic C# SDK 12.44.0**

`client.Beta.Files` and `client.Beta.Skills` are the beta Files and Skills services of the Anthropic C# SDK. In version 12.44.0 (2026-08-27) they stopped sending two dated beta headers:

```text
files-api-2025-04-14
skills-2025-10-02
```

From that release they returned the same shapes as the non-beta services, `client.Files` and `client.Skills`. The model type names differ: they carry a `Beta` prefix and live under `Anthropic.Models.Beta`. One exception applies to raw HTTP, where a request that still sends either header keeps receiving the beta shapes.